**Q: If a contract has a liability cap at all, I assume /review-contract treats that clause as fine. Correct?**

No. The /review-contract skill in Anthropic's legal plugin lists four common problems with limitation of liability clauses. First, the cap may be set at a fraction of fees paid, such as "fees paid in the prior 3 months" on a low-value contract. Second, carveouts (liabilities left outside the cap) may be asymmetric and favor the drafter. Third, carveouts may be so broad that they effectively eliminate the cap, as with "any breach of Section X" where Section X covers most obligations. Fourth, there may be no consequential damages exclusion for one party's breaches.